Restricting Claude to a list of approved Slack channels, as a healthcare organization does to keep protected health information out of its reach, depends on switching Claude on or off channel by channel. An organization must meet the general prerequisites for Claude Tag, the Claude app for Slack, and also be on the plan that has this per-channel setting, which is the Enterprise plan.